A memory store in Claude Managed Agents is a store that the agent reads before starting and writes to when done. A recurring agent that tracks SaaS pricing can check what it found last week and then report a change, such as "compute costs are 15% lower since last week." An incident response agent can look up past incidents there and recognize a pattern instead of diagnosing from scratch.